**Q: Is it true that Claude can close a Claude Code session itself? I assumed only I could do that.**

It is true, in two situations. Claude Code includes a built-in tool named `EndConversation`, which ends the session. The first situation is rare: cases of sustained abusive input. The second is one that you start yourself, by asking Claude to end the session and then confirming. The request is followed by a confirmation, so in that case there are two steps on your side before the session ends. If you see `EndConversation` in Claude Code's set of tools, ending the session in these two situations is what it is for.